Up to 2 hours can pass between enabling the record of Anthropic personnel's data access and the start of recording, and access in that window may go unrecorded. Platforms offering Enterprise Frontier Safeguards (EFS) on Claude Platform, Claude Platform on AWS, or Claude Models on Google Cloud (Anthropic managed) face the delay in new workspaces too: creating one with EFS on enables the feature before any request arrives but doesn't remove the wait. This is the start-up behavior of Access Transparency in the Compliance API.